A veterinary clinic's appointment-reminder service is about to get friendlier wording from Claude, and its developer wants to try a few prompts without opening an editor or starting a project. She would rather type one command in the terminal she already has open.

Anthropic's command-line tool for the Claude API, named `ant`, covers this. It exposes every API resource as a subcommand, so the words after `ant` select which part of the API to call. The Messages API is reached through `ant messages create`:

```bash
ant messages create \
  --model claude-opus-5-6 \
  --max-tokens 1024 \
  --message '{role: user, content: "Write a short reminder for a cat vaccination visit"}'
```

The command works once the binary is installed and authenticated. When she later needs a different API resource, she stays in the same tool and switches to that resource's subcommand.